**When an MCP Inspector load test can't save its per-call file**

If the path given to `--output` can't be written during a `--load` run, the MCP Inspector CLI still prints the summary of the run. Only after that does it exit `1`, reporting `output_write_failed`. A separate restriction applies to the command line itself: combining `--load` with `--output-format` is refused, so leave that flag off when saving the NDJSON record of each measured call.